**`BetaDreamErrorObject`**

`BetaDreamErrorObject` is an object type in the Claude API's beta Dreams feature. It gives the failure detail for a dream whose `status` is `failed`. A dream is an asynchronous job that uses past sessions to produce a reorganized version of a memory store, and `failed` is one of the final statuses that such a job can reach.